**My app built on the Claude Agent SDK has one conversation per user. How do I go back to a particular user's conversation rather than whichever ran last?**

Store each conversation's session ID, read from `session_id` on the result message, and pass it to the `resume` option of `query()`. The agent then carries on from wherever that session stopped, with its full context.

In Python:

```python
options = ClaudeAgentOptions(
    resume=session_id,
    allowed_tools=["Read", "Edit", "Write", "Glob", "Grep"],
)
```

In TypeScript:

```typescript
query({
  prompt: "Now implement the refactoring you suggested",
  options: {
    resume: sessionId,
    allowedTools: ["Read", "Edit", "Write", "Glob", "Grep"]
  }
})
```

A response that builds on the earlier work, instead of starting from scratch, confirms that the session was resumed with its prior context.